The `state` returned by `GET /v1/organizations/compliance_settings`, a beta endpoint of the Claude API, follows an inheritance rule for organizations that have a parent organization. Such an organization reads the state inherited from its parent's configuration. The exception is when the Compliance API is on for that organization by itself, in which case it reads `enabled`. The `state` field is the one that reports whether the Compliance API is enabled.